Taking a user out of a workspace, or changing their workspace role to something like `workspace_admin`, puts the `user_...` ID first in the Python SDK call to the Claude Admin API and passes the workspace as `workspace_id=`. That differs from adding or listing members, where the `wrkspc_...` ID comes first. A Claude Console organization makes these changes with `ANTHROPIC_API_KEY` unset and an access token in `ANTHROPIC_AUTH_TOKEN`. The methods are `remove` and `update` on `client.organization.workspaces.members`.

```python
client = anthropic.Anthropic()

removed_member = client.organization.workspaces.members.remove(
    "user_01WxYzAbCdEfGhJkMnPqRsTu", workspace_id="wrkspc_01JwQvzr7rXLA5AGx3HKfFUJ"
)
```